**Q: Which hosted vector database does the Vertex AI course on Claude Academy use for its RAG lesson? I want to set it up before I start.**

The RAG (retrieval-augmented generation) implementation lesson in "Claude with Google Cloud's Vertex AI" uses a custom Python class named `VectorIndex` as its vector database. A vector database stores embeddings, the numerical representations of text, and lets you search them. `VectorIndex` provides the basic functionality for that and handles three jobs: vector storage, distance calculations using cosine similarity, and document retrieval.

You create an instance like this:

```python
store = VectorIndex()
```

After that, `store.add_vector(...)` saves an embedding with its text, and `store.search(...)` returns the most similar stored chunks with their cosine distance scores.